A developer adds `stream: true` to an existing `client.messages.create` call, hoping for incremental output from the Claude API, and gets an exception instead. With the Anthropic Ruby SDK this outcome is expected, because streaming has a dedicated method and `create` refuses that option by raising `ArgumentError`. The method to use is `client.messages.stream(...)`, which returns a stream object to read from.

```ruby
stream = client.messages.stream(
  model: :"claude-opus-5-6",
  max_tokens: 64000,
  messages: [{ role: "user", content: "List three uses for baking soda" }]
)
stream.text.each { |text| print(text) }
```